**Bug report: our UI showed a blank reply even though the Claude response had a `fallback_message` iteration. Doesn't that entry mean the second model succeeded?**

It means less than that. In server-side fallback, the Messages API beta that retries a refused request on another model, a `fallback_message` entry in `usage.iterations` records that a fallback model ran. Running and answering are separate things: the fallback model can decline as well, and in that case your app is handed the last refusal.

Test two conditions. First look for the `fallback_message` entry, then read `stop_reason`. Any value other than `refusal`, such as `end_turn`, means the fallback model answered. When it is `refusal`, show your refusal handling. The feature requires the `server-side-fallback-2026-07-01` beta on each request.